How much you can administer in Claude for Government depends on whether you are a User, an Owner, or a Primary Owner. If you expected to manage something and cannot, or you think you were given the wrong level of access, your organization's owner is the person to contact. The value that currently applies to you is shown in the read-only Role field of the Account tab.